**Q: The Cookbook's knowledge graph demo only uses little Wikipedia blurbs. My documents are long, so does this approach not apply to me?**

It applies. "Knowledge graph construction with Claude" in the Claude Cookbook fetches summaries from the Wikipedia REST API instead of full articles to keep token costs low. For production, you chunk your full documents, and the extraction logic is identical.

The six articles were picked on purpose: Apollo program, Apollo 11, Neil Armstrong, Saturn V, Buzz Aldrin and Kennedy Space Center. They share entities such as NASA, the Moon, several astronauts and a launch vehicle, but each article names them slightly differently. That overlap gives entity resolution, the step that merges different names for the same thing, real work to do.